`mime_type` is an argument of `@mcp.resource()` in the MCP Python SDK. It sets the MIME type of a resource, a standard label describing what format the returned data is in. This line from version 2 of the SDK labels an agenda:

```python
@mcp.resource("agenda://spring-workshop", mime_type="text/markdown")
```

Because the value is `text/markdown`, Claude Code knows that the attached agenda is written in Markdown.